**Mentioning "workflow" in a Claude Code prompt**

Using the word "workflow" in passing within a Claude Code prompt stopped acting as a trigger on June 15, 2026. An explicit phrase is what it takes, for instance "workflow:" or "run a workflow". Release 2.1.178 made this adjustment, along with a switch to purple shimmer highlighting, to the feature called the workflow prompt keyword.